**`vscode://anthropic.claude-code/open` links and the VS Code output log**

`vscode://anthropic.claude-code/open` is a link form for Claude Code's VS Code extension that can carry a prompt. Since version 2.1.333, these links refuse prompts over 5,000 characters.

```
vscode://anthropic.claude-code/open
```

The same version changed the extension's output log. After start-up, Claude Code's debug lines are shown there only when the log level is Debug.